A startup CTO has budget for one improvement before letting agents run overnight without supervision. She has to decide where the money matters most.

Boris Cherny, creator of Claude Code at Anthropic, gave his view during an Office Hours conversation with Spotify's Niklas Gustavsson. He was talking about closed-loop development, in which an agent is given a task, may have to fan out and break it down, and does a lot of work without a human in the loop. In that setting, Cherny said, verification is "just the single most important thing." He added that one of the common mistakes he sees is companies under-investing in how well the verification loop works. Gustavsson agreed and said it was true for Spotify as well, where strengthening test automation was one of the major changes to engineering practice.